**What an agent must be told about a client-run tool**

A Claude Managed Agents agent needs to know what a client-run tool is called, when it is useful, and what input it expects. The purpose goes in `description`, at least one character long. Expected parameters go in `input_schema`, an object-typed JSON Schema where `properties` and `required` may be left out. The identifier goes in `name`, which must be unique and match `^[a-zA-Z0-9_-]{1,128}$`, ruling out spaces and dots. With `"type": "custom"` these form a complete custom tool for `POST /v1/agents` (beta header `managed-agents-2026-04-01`).

```json
{
  "type": "custom",
  "name": "get-queue-length",
  "description": "Return how many jobs are waiting.",
  "input_schema": {"type": "object"}
}
```